**A dropdown with one option too many**

A warehouse-robotics firm runs its troubleshooting assistant on Claude Platform on AWS, where Claude should query a remote fault-log server. An internal settings page offers three version strings, copied from a Claude API project, and an engineer must decide which to keep.

The feature is the MCP connector, which reaches remote Model Context Protocol servers. On Claude Platform on AWS it is in beta for all models, through both the Messages API and Managed Agents. Messages API requests there send one of two beta headers: `mcp-client-2026-11-21` or `mcp-client-2025-11-20`.

The extra option is `mcp-client-2026-09-15`. It is listed for the Claude API and for Claude Models on Google Cloud (Anthropic managed), but not for Claude Platform on AWS, so the engineer removes it from the dropdown and keeps the other two.